**Q: Just checking: Gmail is optional for the review-reputation skill in Anthropic's Small Business plugin, right?**

Yes. Gmail is one of two optional sources, and it adds complaint and praise language found in email threads. The other is a support desk, Zoho Desk, which adds tickets by customer, priority and status, so complaints arrive in the customer's own words. Two further inputs are marked as always available. One is web research on publicly visible reviews on Google, Yelp and Facebook. The other is reviews that the owner pastes in or exports, which come with dates and ratings; the review-reputation skill calls these "the best source there is."